**How zero data retention shows up in a blocked browser call**

When a data retention arrangement, zero data retention (ZDR) being one example, is what stops a browser from calling the Claude API directly, the 401 says so in its wording. After `CORS requests are not allowed for this Organization`, the text continues `because of custom retention settings`, a phrase reserved for such arrangements. Any other organization or workspace setting that blocks browser requests yields the ending `because of its settings`.